**What MacOS-MCP lets an agent do**

MacOS-MCP, an MCP server in the Claude marketplace, enables agents built on large language models (LLMs) to carry out real-world tasks on a Mac. Its listing gives six examples: app launching, window management, UI interaction, browser automation, desktop state capture and shell execution. The server performs these tasks using the native accessibility and automation APIs of macOS.